**Taking a User out of an RBAC Group in Claude Enterprise**

Ending a User's membership in an RBAC Group of a Claude Enterprise tenant requires a DELETE request to the Claude organization API that carries two IDs in its path, one for the group and one for the User. The API cannot make this change to groups that an identity provider provisioned (source type `"scim"`). The operation's name is Remove RBAC Group Member:

```
DELETE /v1/organizations/rbac_groups/{rbac_group_id}/members/{user_id}
```